Four steps are enough for a version upgrade in the code-modernization plugin for Claude Code: `preflight`, `assess`, `uplift` and `verify`. The rule-mining steps `extract-rules` and `review` can be left out, since the existing code is kept. A large system gains a unit order and an approved phased plan by adding `map` and `brief`. One check guards against mislabelled work: when the delta catalog, which lists what the new version breaks in this code, shows that most of the code would be rewritten, the `uplift` command reports it and directs the user to `transform`.